An internal help bot at a shipping-container manufacturer gets one question often: "Am I in the design group on claude.ai?" The bot only needs to look things up in the company's Claude Enterprise organization, and the developer is deciding which key to give it.

User management through the Admin API launched on July 14, 2026, in beta for all Claude Enterprise organizations. In that launch, an Admin API key with the `read:org_audit` scope could call every user-management `GET` endpoint. For a lookup-only bot, that scope is sufficient.

The header rule still applies per resource. Reads of members and invites take no beta header, while reads of groups and custom roles need this one:

```
anthropic-beta: ce-user-management-2026-07-13
```

The design-group question is a group request, so the bot sends the header.